**Briefing: how the Anthropic SDK for Go's review rules treat callers' data**

Several rules in the `REVIEW.md` of anthropics/anthropic-sdk-go concern what SDK code does to values as they pass between a caller and the API. All of them describe findings that reviewers report as Important.

**Requests.** Code is reported when it validates, reorders, defaults or drops part of a request the caller built. A client-side copy of validation that the API does is reported as well.

**Unknown values.** An SDK version may meet an enum member, a union variant or a field that it does not know. Code that fails on such a value is an Important finding.

**Optional scalars.** In this SDK an optional scalar field has the type `param.Opt[T]`. When a hand-written `ToParam` sets such a field, the repository's own rules expect `paramutil.ToOpt(r.X, r.JSON.X)`, where `X` is the field. The helper keeps an absent value and a `null` apart from zero, and a `ToParam` that sets the field without it is reported.

**Unions.** A type switch on `AsAny()` is flagged when all it does is read a field that the union itself already carries.

**Slices.** A Go variadic parameter should not be the target of `append`, because the append can write into the caller's slice. The rules offer two alternatives, `slices.Concat` and a new slice. With `a` as the variadic parameter and `b` as the additional elements, the first looks like this:

```go
slices.Concat(a, b)
```